**Q: Am I right that anything I publish through the grtwo-docs plugin for Claude has to be public, and that it only accepts Markdown?**

No on both counts. The grtwo-docs plugin, which publishes shareable documents from inside a Claude conversation, accepts either Markdown or HTML as content. A published document can be a public grtwo-docs link or a restricted one, so public access is one of two options. Each publish returns a URL that you can share. For example, you could draft meeting notes in Markdown with Claude, publish them as a restricted grtwo-docs link, and then send the returned URL to a colleague. The plugin's tool for publishing is named `publish_document`.